A **Headers helper script** is an alternative to connector sign-in for a server that accepts a token in a header. It matters when Claude Desktop migrates to the Enterprise Admin Console, because the migration doesn't carry over the sign-in to any connector that asks users to click **Connect**. If users sign in with the organization's identity provider (OIDC), every connector they had signed in to asks again.